Code that reads Claude project events and role-based access control (RBAC) role events from the Claude Compliance API endpoint `GET /v1/compliance/activities` can handle a common set of fields the same way for both. The two organization identifiers, `organization_id` and `organization_uuid`, may be strings, null, or absent. The `type`, `id` and `created_at` fields are optional as well. One shared field is not marked optional, and it holds an object such as `UserActor`, `APIActor` or `UnauthenticatedUserActor`. That field is `actor`.